**Using "No seat assigned" to swap two users' seat types**

"No seat assigned" frees a seat, which allows a swap on a legacy Claude Enterprise plan without a purchase. Suppose all ten Chat + Claude Code seats are assigned, User A holds one of them, and User B is on Chat. In Organization settings > Members:

1. Change User A to "No seat assigned," freeing one Chat + Claude Code seat.
2. Change User B to "Chat + Claude Code," filling the freed seat.
3. Change User A to "Chat."